**Why two agents on one server can handle a declined request differently**

Consider two agents on a self-hosted Claude Managed Agents server that uses the `anthropic` provider with default settings, one with a pinned inference region and one without. When a safety classifier declines a request from the unpinned agent, another Claude model selected by Anthropic, possibly a less capable one, can write the answer, and no event says so. For the pinned agent the server makes no such request. The mechanism is server-side model fallback, and no provider other than `anthropic` offers it.